**User confirmation and input display in MCP clients**

Model Context Protocol (MCP) clients have two user-facing security recommendations for tool calls in specification version 2026-07-28. A client SHOULD prompt for user confirmation on sensitive operations. It SHOULD also show tool inputs to the user before calling the server, to avoid malicious or accidental data exfiltration. Tools are the operations an MCP server exposes for a language model to invoke.